# Design note: how Remote Control follows the terminal conversation in Claude Code

Remote Control connects a phone or browser to a Claude Code session on your machine, and the device follows whichever conversation the terminal has open. Four commands and events change that conversation.

**In-place changes.** Compaction is shown on connected devices as progress, then as the point where the conversation was compacted. `/clear` resets the device's view along with the terminal's.

**Switches.** `/resume` opens another conversation, and `/teleport` pulls a cloud session (one that runs on cloud infrastructure) into the terminal. After either command, new messages flow both ways between the device and the newly opened conversation. Its earlier history isn't delivered to the device, and with `/resume` its title isn't either. Returning the device to the original conversation takes a `/resume` in the terminal to switch back.

**The share link guard.** Following the terminal has a consequence for a session with a share link: people holding the link would see the newly opened conversation. To prevent that, Remote Control disconnects when `/resume` or `/teleport` opens another conversation and the connected session has a share link. It also disconnects when Claude Code can't check whether a link exists. Running `/remote-control` in the terminal connects the new conversation. The share link check requires Claude Code v2.1.324 or later.

**Divergence during an outage.** A connection can fail while the local session keeps going. If compaction rewrites the conversation in that interval, or you switch with `/resume`, reconnecting with `/remote-control` makes Claude Code archive the server session it had been using. That session can still be found among your archived sessions at claude.ai/code.